**Is naming a backup model all that a fallback request needs?**

*I assumed I could add a fallback model to my ordinary `client.Messages.New` call for Claude Fable 5.2 in Go and be done. What else is involved?*

Server-side refusal fallback is a beta, so the request goes through `client.Beta.Messages.New` and carries both the beta and the `Fallbacks` list:

```go
resp, err := client.Beta.Messages.New(ctx, anthropic.BetaMessageNewParams{
    Model:     "claude-fable-5-2",
    MaxTokens: 16000,
    Betas:     []anthropic.AnthropicBeta{anthropic.AnthropicBetaServerSideFallback2026_07_01},
    Fallbacks: anthropic.BetaFallbacksParamUnion{
        OfBetaFallbackArray: []anthropic.BetaFallbackParam{{Model: anthropic.ModelClaudeOpus4_8}},
    },
    Messages: []anthropic.BetaMessageParam{ /* ... */ },
})
```

With both in place, Claude Opus 4.8 re-serves a policy decline within that call. This request shape is documented only for the Claude API and Claude Models on Google Cloud (Anthropic managed). Other platforms use the client-side middleware from `lib/betafallback`.